An after hook is whatever follows the parent's `execute` call in a driver's overridden `execute`, for the beta browser toolset in Anthropic's Python and TypeScript SDKs. It receives the result and may change it. The override can also refuse a call by raising `ToolError`, or throwing it in TypeScript. In this Python sample, `redact` is your own function:

```python
def execute(self, context, name, input):
    result = super().execute(context, name, input)
    return redact(result) if name == "get_page_text" else result
```

Because any `execute` override makes every member count as implemented, disable unserved members with `configs`.